Reading the response body solves some failed Workload Identity Federation token exchanges and tells you nothing about others. If Anthropic's reply to `POST /v1/oauth/token` spells out what is wrong with the request, you are looking at a `400 invalid_request_error` and can fix it from that text. If the reply says no more than `Authentication failed`, it is a `401 authentication_error`. In that case, open the Claude Console's authentication history (`https://platform.claude.com/keys/workload-identity?tab=history`), which holds the reason for the denial.